**Finding the identifier for a failed claude.ai connector attempt**

To get an identifier for a failed MCP (Model Context Protocol) connector connection or sign-in on claude.ai, trigger the failure again and read the URL of the error page. In the example below, the value to copy follows `flow_id=`:

```text
.../customize/connectors?step=start_error&flow_id=ofid_d32594c73257a651
```

The error message includes it as well. This identifier is the reference ID, and you can recognize it by its `ofid_` prefix.